**The `anthropic_beta_rbac_group_member` Resource**

The Anthropic Terraform provider manages an Anthropic organization and its Claude Managed Agents resources as code. It is published at the source address `anthropics/anthropic` and is in public beta, which means that it is pre-release software and that breaking changes may require updates to a configuration. Among its resources is `anthropic_beta_rbac_group_member`, which represents one User's membership in one RBAC Group.

A membership is defined by a pair of identifiers, and the resource's schema requires both of them as String arguments. The `rbac_group_id` argument holds the ID of the RBAC Group, and the `user_id` argument holds the ID of the User. Neither argument can be updated in place. When a configuration changes either value, Terraform replaces the resource, meaning that it destroys the existing membership resource and creates a new one.

Alongside those two inputs, the resource exposes three read-only attributes, all of type String. They are available to read but are not set in the configuration:

- `created_at` is an RFC 3339 timestamp recording when the User was added to the RBAC Group.
- `email` is the email of the User.
- `id` is the ID of the User.

The `id` attribute is described in the same terms as the `user_id` argument: it is the User's ID. The group side of the membership is identified by `rbac_group_id`. The schema lists no optional arguments, so the two required IDs are the only values written in a membership block.